At a city transit app, typing "emergency" into an internal form is enough to get a much larger Claude allowance. The developer who maintains the form has noticed it being used on quiet afternoons when nothing is broken.

The form raises caps through the Spend Limits API, which lets Claude Enterprise organizations set a spend limit per member with `POST /v1/organizations/spend_limits` (Enterprise Admin API key, `write:spend_limits` scope). A temporary raise for an incident responder should be gated on the organization's incident management system. For example, the form can require an incident ID and make the call only when that incident is live and the member is assigned to it.

The same system supplies the end point. Once it marks the incident closed, the tool restores the cap recorded before the raise, or deletes the override if the member had none.